**What does Claude Cowork emit over OpenTelemetry? Enterprise only, I assume?**

OpenTelemetry is available on both Team and Enterprise plans, so it is not limited to Enterprise. Under the expanded support that Anthropic announced on April 9, 2026, Claude Cowork emits events for tool and connector calls, for files read or modified, and for skills used. The events also record whether each AI-initiated action was approved manually or automatically. Admins configure OpenTelemetry from the admin console.